# Design note: release mechanics for Claude Code plugins, with and without a `command` source

This note covers how changes in a Claude Code plugin marketplace, a `marketplace.json` catalog, turn into changes on users' machines.

## The usual path: versions

Claude Code computes a version for each plugin, consulting `plugin.json` before the marketplace entry. A user gets a fresh copy only when this value differs from what they hold, so a maintainer ships a release by changing `version`.

To keep users on a chosen version, a maintainer controls the ref, commit, or tag they get. There are three mechanisms:

- A plugin entry with a `github`, `url`, or `git-subdir` source accepts `ref` for a branch or tag and `sha` for a commit.
- The add command accepts a `#<ref>` suffix. Adding `your-org/your-marketplace#stable` fetches that branch or tag of the catalog.
- Tags of the form `<plugin>--v<version>` are what a dependency's version range resolves against.

## Changing a `command` source

A plugin entry can use a `command` source, whose command Claude Code runs in the background once per session. Editing the `command`, or switching the source's `mode`, does not take effect by itself: the new command runs only after the user installs or updates the plugin again.

Once a user's copy of the marketplace has the edit, two things happen:

1. The once-per-session run stops for that user, and the tool's new output no longer reaches them.
2. The Errors tab in `/plugin` gains an entry listing the new command and the `claude plugin update` command to use.

A release plan for such an edit should include telling users to run that listed command in a terminal. Claude Code then shows them the new command and asks for their acceptance.